**Working with files from Go**

A Go program that needs to upload files to Anthropic's API, enumerate them, read their metadata, fetch their content or remove them uses the beta Files API. The Anthropic Go SDK, anthropic-sdk-go, groups those five operations under `client.Beta.Files` as `Upload`, `List`, `GetMetadata`, `Download` and `Delete`. Whichever one you call, pass the context first and check the `error` that comes back beside the result.

```go
// params is an anthropic.BetaFileListParams value
page, err := client.Beta.Files.List(ctx, params)
if err != nil {
	return err
}
```